**I'm new to Claude Managed Agents and would like the agent to review code that lives on GitHub. How does the repo get into the session? I'm using Python.**

Mount it when you create the session. `client.beta.sessions.create` takes a `resources` list, and an entry of type `github_repository` attaches the repo:

```python
import os

session = client.beta.sessions.create(
    agent={"type": "agent", "id": agent.id, "version": agent.version},
    environment_id=environment.id,
    async_tools={"type": "enabled"},
    resources=[
        {
            "type": "github_repository",
            "url": "https://github.com/owner/repo",
            "mount_path": "/workspace/repo",
            "authorization_token": os.environ["GITHUB_TOKEN"],
            "checkout": {"type": "branch", "name": "main"},
        }
    ],
)
```

The entry gives the repository's `url`, the `mount_path` where it is mounted, an `authorization_token` read here from an environment variable, and a `checkout` selecting the `main` branch. The `agent` and `environment` objects must already have been created.